**Sign-ins supported by the `claude-security` sandbox**

The sandbox of `claude-security`, the Claude Security plugin's shell command, works with three kinds of sign-in:

* Your Claude Code login
* Your active `gcloud` account
* Your provider's access key, API key, or token from environment variables

Other cloud provider sign-ins aren't supported in it. On Linux, if you use an AWS profile, AWS SSO, `az login`, or Application Default Credentials, run the vulnerability scan in a Claude Code session instead.